Four teams at a wedding-planning platform write in Go, Java, C# and PHP. They want one log format for failed keyless sign-ins to the Claude API: status, error details and request ID.

The sign-in is a Workload Identity Federation exchange of an identity provider's JWT for an Anthropic token. The Anthropic SDK reports its failure as `WorkloadIdentityError`, with these variants:

| SDK | Error type |
| --- | --- |
| Ruby | `Anthropic::Credentials::WorkloadIdentityError` |
| Go | `error` |
| Java | `UnexpectedStatusCodeException` |
| C# | `WorkloadIdentityException` |
| PHP | `OAuthException` |

Each gives the HTTP status and the error details from the response body, so those two log fields are always filled. The request ID field must be optional, because the C# and PHP SDKs don't give it. The other SDKs give it on the error, in the exception's response headers, or in the error's message.